**Storage window: Code sessions (Claude Desktop on 3P)**

The **Storage** window in Claude Desktop on third-party (3P) shows Code sessions in a list. The user selects sessions, and the app removes their Git worktrees, including files that Git ignores. The sessions and their conversations stay. The list leaves out worktrees that the app can't safely remove and the worktrees of sessions that are running or open. If a selected worktree has uncommitted changes, the app asks the user to confirm, and then those changes are lost. Users can't undo the removal.